**Do I need the workflow text to track a run or report on it?**

*I'm building a small status view for Claude Managed Agents dynamic workflow runs: progress, outcome, cost. I figured step one was getting the agent to print its workflow after every run. Is that required?*

It isn't. In Claude Managed Agents (beta), following a workflow run doesn't depend on reading the workflow the agent wrote, and neither does reporting the run's result or its cost. Skipping it also saves a paid turn, because the text is available only by asking the agent.

For tracking, use the session's events: `workflow_run.created` gives the run and phase names, and `workflow_run.status_ended` marks the end, with the outcome in `result.type`. Save the workflow read for cases like improving a past run's quality, cost or speed.